**Which M3 calls show up in the Claude for Manufacturing sample plant profile?**

The Infor M3 version of the `### ERP scope` section has a Calls line, and the sample in the `onboarding` skill's `erp-scope.md` names nine M3 calls. Seven are listed as answering: MMS200MI, MMS060MI, PMS100MI, OIS100MI head, MWS411MI, PPS200MI and CRS620MI. Two are marked as not used: MMS200MI_GetItmPrice and OIS100MI_SearchQuotation. The line reads:

```markdown
- **Calls:** MMS200MI, MMS060MI, PMS100MI, OIS100MI head, MWS411MI, PPS200MI,
  CRS620MI - answer. MMS200MI_GetItmPrice, OIS100MI_SearchQuotation - not used
```

Calls is one of the lines that differ when the plant's ERP is Infor M3, and these statuses belong to the sample plant.